**Q: I assumed a skill's description was just a label for people browsing the list, so I left mine vague. Is that a problem for skills I provision to our Claude organization?**

The description is more than a label for people. Claude uses it to help determine when to apply the skill automatically, so vague or inaccurate wording gives Claude less to go on.

Owners on Team and Enterprise plans who provision skills through **Organization settings > Plugins & skills** should write descriptions that are clear and that accurately reflect what each skill does. For example, "Formats weekly sales figures into the standard regional report" says far more than "Reporting helper." Users can also click a skill in **Customize > Skills** to preview its contents and description, so precise wording serves them as well.